**Revenue realized in the sample pipeline spec**

Revenue realized is a metric in the sample pipeline spec of the report-builder skill, from Anthropic's Small Business plugin. It means invoices paid in the period, and it is deliberately taken from the books in QuickBooks rather than from HubSpot, the CRM (customer relationship management system). The spec's Notes give the reason: "CRM deal values are forecasts; invoices are facts."

```
Revenue realized  =  invoices paid in period                [QuickBooks]
```